**How does my worker sign in from AWS or Google Cloud?**

Every self-hosted sandbox in Claude Managed Agents (beta) has a worker, a program on your infrastructure that runs bash and file tool calls, and that worker must authenticate. In some deployments it does so with the cloud platform's own credentials, so there is no environment key for it to use. This applies when you reach the service through Claude Models on Google Cloud (Anthropic managed) or through Claude Platform on AWS.